**Q: I assumed I'd have to type out my equations before Claude could do anything with them. It only reads text, right?**

That assumption is mistaken. Claude can process visual content, so a photo of your handwritten notes works as input. It reads the mathematical notation on the page and translates it into proper LaTeX syntax, the typed commands that render as typeset equations. For an instructor, this changes where the time goes. Instead of wrestling with typesetting commands or with the formatting of boxes around theorems and examples, you can spend your effort on pedagogy: what to explain, in what order, and with which examples. Upload photos of the handwritten pages to a Claude chat and describe the course materials you want made from them.